To keep a plugin on your Claude account, find it among the available plugins in the Discover tab of Customize > Plugins, select it, and click "Add." The plugin is then saved to your account. Should you no longer want it there, the way to take it off is to open that plugin and choose "Remove."